**Restricting a federation rule by AWS account ID**

Can a Workload Identity Federation rule for the Claude API check the AWS account number separately from the role ARN? It can. The token's `https://sts.amazonaws.com/` claim contains a field holding the account, and the rule can match on it. Doing so adds an extra check that still applies if someone writes `subject_prefix` incorrectly. The field is `aws_account`, and the rule matches it with a CEL `condition`.